**Troubleshooting: `path couldn't be checked` in a Claude Code plugin**

*Symptom.* A plugin's skills are missing, and `/plugin` shows the path along with the code that the operating system returned:

```text
skills path couldn't be checked: /home/user/my-plugin/skills (ELOOP)
```

The shell command `claude plugin list` words the same error differently:

```text
Path not found: /home/user/my-plugin/skills (skills, ELOOP)
```

Despite the words "Path not found" in the second form, the operating system's answer was an error other than "not found". The code in parentheses identifies it.

*Causes and fixes.* The causes include these:

| Code | Cause | Fix |
| :- | :- | :- |
| `ELOOP` | A symlink in the path points at itself or forms a loop | Replace the self-pointing symlink with a real folder, or delete it |
| `EIO` or `ESTALE` | The path is on a broken or stale network mount | Remount the share |
| `EACCES` | A directory above the path denies you permission to traverse it | Restore your execute permission on the directories above the path |

*After the repair.* Run `/reload-plugins`, or restart Claude Code, to load the plugin or component.

*Version note.* Before v2.1.265, Claude Code showed no error when it couldn't check a default component folder such as `skills/`. It treated the folder as absent and loaded the plugin without that component. On those versions, a looping symlink at `skills/` left the plugin without its skills and printed no message explaining why.